To connect a new data source, the user asks Claude for the sign-in link. That is the method given in the Claude marketplace listing for Windsor.ai, the plugin that lets Claude query 350+ sources such as Instagram, Meta Ads and HubSpot. The listing adds that the free plan covers a single source and that going beyond one means a paid plan.